# Usage Tiers in the Claude API

Every Claude API organization has a usage tier, a level that runs from Tier 1 up to Tier 4. The tier belongs to the organization, and two of the organization's limits follow from it.

## The two limits a tier controls

The first is the rate limit. Which rate limit applies to an organization depends on the usage tier it currently holds, so asking "what governs our rate limit?" leads directly to asking "which tier are we in?"

The second is the monthly spend limit. The same tier that decides the rate limit also decides this one, and the monthly spend limit grows as the organization progresses through the tiers. An organization in Tier 3 therefore has a higher monthly spend limit than it had in Tier 2.

## How an organization moves up

Progression is automatic. As an organization uses the Claude API and reaches certain thresholds, its tier increases by itself, from Tier 1 toward Tier 4. The trigger is reaching those thresholds, so moving between these tiers does not depend on submitting a request.

## Finding the current tier

Because the tier can change as the API is used, the level an organization held earlier may no longer be the one it holds today. The current value is displayed at Settings > Limits.

## Review questions

1. *What determines a Claude API organization's rate limit?* Its usage tier.
2. *What else does that tier set?* The monthly spend limit, which rises with the tier.
3. *Where is the tier shown?* At Settings > Limits.